A bulk revocation of the projects shared with a role-based access control (RBAC) group is logged by the Claude Compliance API, and the record covers that group's shares in one organization. In the result of `GET /v1/compliance/activities`, `revoked_count` tells how many distinct projects were affected and `group_id` tells which group lost the shares. The projects themselves are identified in `claude_project_ids`, an array that is optional and may be missing. This record's type is `group_project_shares_revoked`.